To fetch only the remote sessions (such as cloud Cowork or Claude Tag sessions) created from a given date onward, a Claude Enterprise integration adds an RFC 3339 timestamp bound to its Compliance API list request:

```bash
curl --fail-with-body -sS -G \
  "https://api.anthropic.com/v1/compliance/apps/sessions/remote" \
  -H "x-api-key: $ANTHROPIC_COMPLIANCE_ACCESS_KEY" \
  -H "anthropic-version: 2026-10-21" \
  --data-urlencode "created_at.gte=2026-06-01T00:00:00Z" \
  --data-urlencode "limit=100"
```

Here the lower bound is `2026-06-01T00:00:00Z`. It is set through the `created_at` range parameters, which offer `gte` and `gt` for the start of a window and `lt` and `lte` for the end.